Last month someone at a property management software company ran Terraform while signed in to the wrong Claude API workspace, and the tenant-messaging agents were planned in the wrong place. The team now keeps a checklist reminding people to verify their login first.

Anthropic's Terraform provider can do that check. When Terraform creates the workspace, a first configuration makes it and a second manages the Managed Agents resources in it. Setting `workspace_id` in the second configuration's provider block makes the provider stop if the credential acts in another workspace:

```hcl
provider "anthropic" {
  organization_id = var.organization_id
  workspace_id    = var.workspace_id
}
```

One kind of credential behaves differently. With a personal or service account key scoped to the organization, `workspace_id` itself determines the workspace, in place of the credential.